**Reading the full error from a replay run**

To see an unabridged Claude API error while replaying captured conversations, look at the terminal, where the whole message is printed. The saved results are deliberately thinner, since API validation messages may echo values from the request. Most errors shrink to a type and a field path. The preserved-thinking conversation check's own 400s are rebuilt from block path, fixed clause and first-changed-message diagnostic, never copied from the server line. This is how `drop_block_probe.py` writes its `--json` output.